A managing partner at a mid-sized investment firm has watched two software rollouts fade out. Licenses were bought, a few people tried the tools, and within months everyone returned to old habits. Before approving an AI platform, she asks who will help her staff change how they work.

In the case of Hebbia, a financial services AI platform powered by Claude, that help comes from Hebbia's AI Strategy team. Under the heading "Deployment," Hebbia's Claude Marketplace listing says the AI Strategy team helps a customer firm roll out AI and manage the change. The stated aim is the outcome she missed in earlier projects: "so people use it and it sticks." The team belongs to Hebbia, so the rollout support comes from the vendor itself.